Breakout rooms and AI Companion features in the Zoom Meeting SDK do not end at the controller: each continues to Level 3 helpers, the layer for specialized sub-features. An app working with AI Companion calls `GetMeetingAICompanionController()` and receives `IMeetingAICompanionController`. An app working with breakout rooms calls `GetMeetingBOController()` and receives `IMeetingBOController`. Both controllers are classed as cross-platform in the singleton hierarchy guide of the Zoom plugin in anthropics/knowledge-work-plugins.